**When standard policy applies despite a ZDR arrangement**

Having zero data retention (ZDR) with Anthropic doesn't change how ineligible features treat data, and the API can't be relied on to block them. Standard retention policy still applies to whatever passes through `mcp_servers` (the MCP connector) or `skills` and `/v1/skills` (Agent Skills) on the Claude API. HIPAA readiness excludes both features as well. A third feature, still in research preview and served at `/v1/tunnels`, is equally ineligible for ZDR and HIPAA: MCP tunnels.